**Looking up one task, and handling an unknown ID (Python Agent SDK)**

A lookup with an ID that matches no task produces `None` under the `task` key, so code should check for it before reading fields. A successful lookup gives `id`, `subject`, `description`, `status`, `blocks` and `blockedBy`. The Python Agent SDK tool that behaves this way is `TaskGet`, whose input is a `taskId`.

```python
# output is the TaskGet output dict
task = output["task"]
if task is None:
    print("Task not found")
else:
    print(task["subject"], task["status"], task["blocks"], task["blockedBy"])
```

Opting in is required, as of Claude Code v2.1.268, except with Claude Opus 4.7, Claude Sonnet 4.6, Claude Haiku 4.5 and earlier models.